An access token printed by `gcloud auth application-default print-access-token` authorizes the request that stops a dream, Claude's memory-reorganizing job, when the platform is Google Cloud (Anthropic managed). The body is empty, and the URL carries both the Google Cloud project and the workspace ID. The call reaches the Cancel a Dream endpoint of the Dreams API, currently in research preview.

```bash
curl https://claude.googleapis.com/v1/projects/$ANTHROPIC_GOOGLE_CLOUD_PROJECT/locations/global/workspaces/$ANTHROPIC_GOOGLE_CLOUD_WORKSPACE_ID/invoke/v1/dreams/$DREAM_ID/cancel -X POST \
    -H "Authorization: Bearer $(gcloud auth application-default print-access-token)" \
    -H 'Content-Length: 0' \
    -H 'anthropic-version: 2026-10-21' \
    -H 'anthropic-beta: dreaming-2026-04-21'
```